# Test plan for a Claude Managed Agents preview accumulator

The unit under test collects `event_delta` text from a Claude Managed Agents stream (beta header `managed-agents-2026-04-01`) into a live preview, then gives way to the buffered `agent.message`, the event sent after the model request completes. Each case replays a fixed event list.

**Case 1: normal reply.** Send `event_start`, two deltas and the buffered message, all sharing one ID, since `event_start.event.id`, each `event_delta.event_id` and the message's `id` are always equal. Expect the first delta to create the entry at `(event_id, delta.index)` and the second to append its `delta.content.text`. Expect the preview to be discarded and the message content rendered at the end.

**Case 2: short preview.** Send deltas spelling "Here is" and a buffered text of "Here is the summary". This must pass. Deltas joined in arrival order are guaranteed to form a prefix of `content[index].text`, and they may stop short because deltas can be shed under load. Assert a prefix and never equality.

**Case 3: interrupted turn.** Omit the buffered message and send `span.model_request_end`. An error or interruption can prevent the buffered event from arriving, but this span event still comes. Expect the open preview to close, as no further deltas will follow.

**Case 4: previews ignored.** Drop every `event_start` and `event_delta`. The final output must match Case 1, because previews are best-effort and the buffered message is the authoritative record.

**Cases not needed.** One connection emits at most one `event_start` per `event_id`, and it delivers nothing for that `id` after the buffered event. Fixtures for a repeated start or a late delta on the same connection describe traffic that the platform rules out.